Revax describes the answers from its AI tax research assistant as fully researched. By Revax's account, each answer is grounded in two things: authoritative sources and the knowledge base of the user's own firm. Revax also says that its answers come with citations to the underlying legislation, case law, and guidance.